Ingrid administers Claude for a furniture retailer that is halfway through replacing its project tracker. Nobody has asked to link the new tracker yet, but she wants to head off such asks until the move is finished and then allow them again.

The beta Claude API calls this a Connector Request Block, which stops members from asking for one directory connector. Setting and removing it share a path:

```
POST   /v1/organizations/connector_request_blocks/{directory_connector_id}
DELETE /v1/organizations/connector_request_blocks/{directory_connector_id}
```

`POST` blocks the directory connector for the organization, whether or not any member asked for it, so Ingrid does not have to wait for a first request. `DELETE` removes the organization's Connector Request Block for that directory connector, so that members can ask for the connector again. She sends the `POST` now and the `DELETE` once the move is complete.